Nine design principles and seven design patterns from the TechWolf AI-First Bootcamp form the basis of one plugin in the Claude plugin marketplace on claude.com. The plugin's stated job has two parts: auditing a project and re-engineering it, with an AI-first approach drawn from those 9 principles and 7 patterns. The marketplace lists this plugin under the name AI-Firstify.